**I'd like my MCP server to have the client pop up a little form asking for someone's GitHub username. What would that request actually look like?**

That is a form-mode elicitation, a server request for user input routed through the client. Under the Model Context Protocol (MCP) 2026-07-28 schema, it looks like this:

```json
{
  "method": "elicitation/create",
  "params": {
    "mode": "form",
    "message": "Please provide your GitHub username",
    "requestedSchema": {
      "type": "object",
      "properties": {
        "name": {
          "type": "string",
          "title": "GitHub Username",
          "description": "Your GitHub username"
        }
      },
      "required": ["name"]
    }
  }
}
```

The `message` is presented to the user and describes what is being requested. The `requestedSchema` object defines one string field, `name`, and lists it under `required`. Form mode is intended for non-sensitive information.